**Prereqs for enabling risk detection on self-hosted Claude Managed Agents?**

There are three:

1. **A release that includes the feature.** Your server must run a self-hosted Claude Managed Agents release that includes risk detection. If yours doesn't, upgrade the server.
2. **The `admin` role.** The person who turns the feature on in the server's console needs this role.
3. **Claude Haiku 5.5 at your inference provider.** The server's inference credential must be able to call `claude-haiku-5-5`.

Risk detection is the feature that reviews your agents' recent sessions and reports risks. With all three prerequisites in place, select **Risk detection** in the console and click **Turn on risk detection**.